Mariam runs a small engineering team at a logistics firm, and she keeps a list of who holds each open format that her team depends on. One entry bothers her: the format her developers use to teach their AI agents company-specific workflows. She had it filed under Anthropic and wants to know whether the list needs changing.

It does. The format is Agent Skills, the open standard that gives agents specialized knowledge and workflows. On Oct 22, 2026, Anthropic announced that it had donated Agent Skills to the Agentic AI Foundation, a foundation under the Linux Foundation. The changelog entry is titled "Agent Skills moves to the Agentic AI Foundation."

Mariam updates her list with three details: the standard is Agent Skills, the donor is Anthropic, and the recipient is the Agentic AI Foundation, with Oct 22, 2026 as the date of the announcement.